Screen 5 of the invention-intake skill, in the ip-legal plugin of Anthropic's claude-for-legal repository, is about detectability: if a competitor infringed the invention, could you tell? The skill says an invention practiced in secret, such as server-side processing, back-office operations or internal manufacturing techniques, may be better protected as a trade secret than as a patent. Its reasoning is that publishing a patent on an undetectable invention gives it to competitors in exchange for an asset that can never be enforced.